# How to take stock of an organization with the Claude API's GET endpoints

An administrator who wants a picture of a Claude API organization can assemble one from `GET` requests in the beta Organization endpoints.

1. **List the people.** Send `GET /v1/organizations/users` (List Users) for the organization's members. To look at a single member, pass their user ID to Get User at `GET /v1/organizations/users/{user_id}`.

2. **Check the rate limits.** List Organization Rate Limits, `GET /v1/organizations/rate_limits`, reports the Messages API rate limits that belong to your organization.

3. **Read the Compliance Settings.** Get Compliance Settings lives at `GET /v1/organizations/compliance_settings`. The same path accepts `POST` for Update Compliance Settings, so the HTTP method decides whether you are retrieving the settings or changing them.

4. **Inspect the IP allowlist.** Get IP Allowlist, `GET /v1/organizations/ip_allowlist`, answers two questions at once: what the organization's allowlist contains, and whether that allowlist is enforced.

5. **List the workspaces.** `GET /v1/organizations/workspaces` is List Workspaces, and `GET /v1/organizations/workspaces/{workspace_id}` is Get Workspace for one of them.

Put together, the top-level requests are:

```
GET /v1/organizations/users
GET /v1/organizations/rate_limits
GET /v1/organizations/compliance_settings
GET /v1/organizations/ip_allowlist
GET /v1/organizations/workspaces
```

The two follow-up requests, Get User and Get Workspace, need an identifier in the path: `{user_id}` for a member and `{workspace_id}` for a workspace.